**Q: I want 12pt Arial across my whole document in the `docx` JavaScript library. I assume I set `size: 12` somewhere?**

The number should be 24, because the `size` value is twice the point size. In the docx-js.md tutorial from Anthropic's Resume Generator demo, `size: 24` gives 12pt, `size: 28` gives 14pt and `size: 32` gives 16pt.

The document-wide default goes in the `styles` option of `Document`, with the font set through `styles.default.document.run.font`:

```javascript
const doc = new Document({
  styles: {
    default: { document: { run: { font: "Arial", size: 24 } } } // 12pt default
  },
  sections: [{ children: [/* content */] }]
});
```

Setting a default font is one of the tutorial's key styling principles, and it describes Arial as universally supported.